**Q: Third time this week I've told Claude Code to use server actions rather than API routes. How do I make it stick?**

Ask Claude explicitly to save the rule to memory. In Claude Code that means CLAUDE.md, the Markdown file that gets read automatically at the start of every session. For example, type:

```text
Save this rule to memory: always use server actions instead of API routes.
```

The next time you open the project, Claude will know the rule. The same approach works for any point you find yourself correcting repeatedly: rather than repeat the correction again, state it as a rule and request that it be saved.